**Q: I pasted our GitLab token into Claude Tag and clicked Connect. How can I tell from the admin settings that it was saved, and which channels it covers?**

Go to **Organization settings > Claude Tag** and, under **Claude's access**, open the **Claude's connectors** tab. GitLab should be listed there. Open GitLab's page and look at the **Access from** table: it lists the token, and **Used at** shows the places where that token applies.

When reading **Used at**, remember that the first GitLab token added from the **Claude's connectors** tab is on in every workspace and channel as soon as it is saved. A later token starts off everywhere until you choose its places under **Assign access** on GitLab's page.